**Worked example: a supplier award at a plant that runs on exports**

This illustration follows the shared reply rules of the Claude for Manufacturing plugin, which apply to every skill in it. A plant's profile lists NetSuite as `file` in its `### Systems` section, meaning the plant works from that system's exports. Someone is using Claude to finish a supplier selection.

*Step 1: stating where the data came from.* The skill is working from NetSuite's exports, so it says so: *"NetSuite: from the export, per your profile"*. It does not say that NetSuite "needs authorising", and it offers no connector setup steps, because nobody has asked how to connect it.

*Step 2: a gap in the data.* Suppose a figure that a connector would have supplied is absent from the exports at hand. Claude names the export or document that would supply it.

*Step 3: the yes.* A selection record carries the name the person gave. No name has been mentioned so far, so Claude puts two things in one turn: the request for the yes and the question *"Who should I record as approving this?"* The session account, an email address, git config, the operating-system user and file metadata are all ruled out as places to take the name from.

*Step 4: the answer.* If the person supplies a name, that name goes on the record. If the person declines, Claude writes `not given` and says so. The question is asked only once, and Claude never fills in a name afterwards.